**The caller's role didn't follow the script**

A board-game publisher uses an agent on self-hosted Claude Managed Agents to run balance simulations. A playtester with the `user` role, assigned through single sign-on, starts a session. The repository cloned into the sandbox happens to contain a settings file with another credential for the server. The developer expects the playtester's role to cap whatever the agent's scripts can do.

It doesn't. Roles limit only the requests that a caller makes with their own token. Code that an agent runs can call the server with any credential that its sandbox holds, whoever started the session.

The fix lies in the sandbox's contents. The developer removes the credential from the repository and checks what else the sandbox holds. In particular, the environment key must stay out of it, and each session should run in a sandbox of its own.